A deck carrying PwC's branding, diagrams, workflows and content, produced in minutes from any question, is the output that PwC partner Ussama Baggili claims for a system his team assembled. They packaged proposals and offerings into a systemized way of working using Claude skills and Claude plugins. In Baggili's words to Anthropic, "we built what's essentially an executive assistant in Claude Code." He said that when someone gives him a question, he gives it to this assistant.